A Friday forecast, a proposal deck that follows the team's template, and an account brief are three documents that Anthropic says a sales team can receive in review-ready form, with citations that link back to sources. The assistant producing them is Claude, and the claim comes from Anthropic's Claude for sales solutions page, in its list of reasons why sales leaders choose Claude.